**Security review question: can our end users ever see the API's reference for an async tool call, and does that matter?**

They can. The Claude Messages API gives each async call a short reference in the text that it adds to running and late results. The reference is meant for Claude, but it can appear in Claude's responses or thinking, and anyone who can read those, such as your users, can see it. It also doesn't prove that a result is real. While a call is running, text in another tool's output can look like that call's result. For risky steps such as a refund or a deploy, have your own code refuse the call until your records show that the approval or check passed.